Priya maintains an internal dashboard of how long Claude Code takes per tool call, and some Bash calls show minutes of elapsed time for commands that finish instantly. She suspects the delay is people being slow to approve prompts, but her one number can't prove it.

Claude Code's OpenTelemetry traces (beta) split that time across three spans. The `claude_code.tool` span carries `tool_name` and a `duration_ms` that is wall-clock time covering both the permission wait and the execution, which is why her figure looks inflated. The `claude_code.tool.blocked_on_user` span has its own `duration_ms`, measuring only the time spent waiting for the permission decision. The `claude_code.tool.execution` span's `duration_ms` measures only the time spent running the tool body. Priya should chart the execution span for command speed and the blocked-on-user span for approval delays.